The `/ip-clause-review` skill, part of the ip-legal plugin in Anthropic's claude-for-legal GitHub repository, has a cross-clause consistency check as Step 4 of its workflow. Its premise is that "IP clauses fail as a system." The step checks five things: whether the license grant matches the scope of what is licensed, whether the warranties cover everything the grant covers, whether the indemnity covers what the warranty promises, whether termination pulls the license back, and whether the IP allocation is consistent with any related statement of work (SOW), order form or side letter.